A tutoring startup runs a scheduled job that keeps Claude's permitted networks in line with its cloud setup. Admin secrets sit in config files, some left over from projects that ended long ago.

For the IP allowlist Admin API (beta, header `admin-ip-allowlist-2026-10-22`), Claude Platform suggests storing fewer keys. In a Claude Console organization, an automated job running on a platform that has an identity provider can authenticate with a short-lived token through WIF, so no long-lived key is stored for it.

Keys that must exist go into a secrets manager and get deleted when nothing uses them. The cleanup covers Console Admin API keys made before the team adopted this API too.

Were the startup a Claude Enterprise organization, a tool that only audits the list would get the `read:ip_allowlist` scope, which permits reading, in place of `write:ip_allowlist`, which also permits replacing the list.